**Port 4318 and collectors for Claude Desktop telemetry**

Port 4318 is usually where an OpenTelemetry collector's OTLP/HTTP receiver listens. In a third-party (3P) Claude Desktop deployment, that receiver is the right target for `otlpEndpoint` whenever the collector's gRPC address does not take OTLP/HTTP as well, and the transport then stays at `http/protobuf`. Only a collector that handles OTLP/HTTP at that same address suits the `grpc` value, since part of the export uses HTTP regardless. The key holding this choice is `otlpProtocol`.